The Portfolio Review tables in the `/pre-meeting` skill's prep doc (Anthropic's Claude for Financial Advisors plugin) quote returns, benchmark returns, targets and current weights as the connected system returned them. Only the +/- and Drift cells are derived, each as the difference of the two quoted figures beside it. A missing figure reads "— pending [connector]", as does any +/- or Drift cell that needs it; an estimated return or a blank that reads as zero is not allowed. The fee basis, net or gross, is whichever the system stated, or reads "— basis not stated by [connector]".